Mei inherited a recipe app along with a finished image of its store artwork. She likes the design but has only the flat picture, so she cannot change the headline or swap in a newer screen.

The screenshot-reference-match skill, part of the AppScreens plugin in the Claude marketplace, addresses that problem. It takes a supplied screenshot or listing artwork reference and rebuilds it as native editable AppScreens layers, meaning separate parts of the design that can be changed in AppScreens. The skill is meant for close matches, where the goal is to stay near the look of the reference. Its listed starting points include Create with Agent and copied Inspiration references. Mei would supply her image as the reference and get back a layered version that she can edit.